An environment key created after a backup can make `helm upgrade` fail for self-hosted Claude Managed Agents even when the servers are ready. The restored database lacks that key, so the Job that checks each environment's key after the servers start fails. To confirm, set `$server` in a second terminal, rerun the server's `helm upgrade`, and read the Job's log while Helm waits. Take the name from `environments` in your server values file.

```bash
server=$(kubectl -n cma-server get deployment -l anthropic.com/role=server -o jsonpath='{.items[*].metadata.name}')
kubectl -n cma-server logs job/$server-environment-<environment-name>
```